# Code Review: Icon Selection in an MCP Client

A developer submitted this TypeScript function for a Model Context Protocol (MCP) client that renders icons. The review measures it against SEP-973 (created 2025-07-15, Final), the proposal that introduced icons. That proposal is a historical record, and the current MCP specification has the last word.

```typescript
export interface Icon {
  src: string;
  mimeType?: string;
  sizes?: string;
}

function pickIcon(icons: Icon[]): Icon | undefined {
  return icons.find(
    (icon) =>
      icon.src.startsWith("https://") &&
      icon.mimeType === "image/png" &&
      icon.sizes === "48x48"
  );
}
```

**The `src` test rejects valid icons.** The required `src` is a standard URI, and an icon may arrive as a base64-encoded data URI as well as a URL. The `https://` prefix check discards the data URI form.

**The `src` test also accepts too much.** Consumers MUST take steps to ensure that URLs serving icons come from the same domain as the client/server or from a trusted domain. This function accepts any host.

**PNG alone is not enough.** A client that renders icons MUST support at least `image/png` and `image/jpeg` (including `image/jpg`). It SHOULD also handle `image/svg+xml` and `image/webp`. Because `mimeType` is optional, the equality check additionally drops icons that leave it out.

**The size comparison is too strict.** `sizes` can name several sizes, as in "48x48 96x96", or be "any" for scalable formats like SVG. When `sizes` is absent, the client should treat the icon as usable at any size. All three cases fail the current test.

**SVG support needs safeguards.** SVG files can contain executable JavaScript, so consumers MUST take appropriate precautions with them. Add those precautions in the same change that adds `image/svg+xml`.